**Q: My export job started failing after the Claude Enterprise organization whose key it used was deleted. Did the Security posture activities go with it?**

The key stopped, but the records remain. An organization's own keys stop working when that organization is deleted, which accounts for the failing job.

Deletion does not remove the organization's Security posture attestation activities from the Compliance API Activity Feed. These are the entries for people attesting to a security control, or changing or clearing an attestation. The feed retains activities for 6 years.

The activities that a person caused still hold personal data during that time: a user ID, an email address, an IP address and a user agent. Reading them takes a key that covers the organization and holds `read:compliance_activities` or `read:org_audit`.